**Q: I thought a Managed Agents session stayed idle until I answered every pending tool call. Mine went back to running while some were still open. Is this a bug?**

Check whether the session has `async_tools` enabled, because that setting makes this behavior expected. In the Claude API's Managed Agents beta, a `session.status_idle` event with the stop reason `requires_action` lists blocking events in `event_ids`, and resolving all of them returns the session to running. With `async_tools` enabled, the session can also go back to running:

- after only some of the blocking events are resolved,
- after an accepted `user.message`,
- with no input from the client at all.

The next idle event can then list other ids, so read `event_ids` afresh each time. An id can also appear in several idle events, so run each call only once.